**Q: What does a tool call from Claude look like in a LangChain XML agent?**

It is a pair of XML tags: the tool's name comes first, followed by the input for that tool.

```
<tool>{tool name}</tool>
<tool_input>{tool input}</tool_input>
```

This is the format described in the Claude Cookbook's Python tutorial "Claude RAG agents with LangChain v1" (March 14, 2024, langchain 0.1.11), which says that Anthropic models have been trained to use XML tags. The tutorial's agent runs on `claude-opus-5-5` and has one tool, `arxiv_search`, which looks up arXiv paper chunks in a Pinecone index. In the sample run for the question "can you tell me about llama 2?", the trace shows `arxiv_search` as the tool name and `llama 2` as the tool input.